In the Code Modernization plugin, the steps `extract-rules`, `harden`, `assess --portfolio`, `reimagine` and `uplift` run as scripted multi-agent jobs that verify findings adversarially. This applies on Claude Code builds that have the Workflow tool. Older Claude Code builds fall back to plain subagents, and the fallback happens automatically.